`file_type` identifies the format of each Zoom recording file, according to the Zoom plugin's Recording & Transcription guide. `M4A` marks an audio-only recording, `MP4` marks video that includes audio, `TRANSCRIPT` marks a JSON transcript, and `VTT` marks a WebVTT caption file. The guide's example switches on the field and passes each file to a `saveFile` helper:

```javascript
switch (file.file_type) {
  case 'M4A':
    await saveFile(file, 'audio');
    break;
  case 'MP4':
    await saveFile(file, 'video');
    break;
  case 'TRANSCRIPT':
    await saveFile(file, 'transcript');
    break;
  case 'VTT':
    await saveFile(file, 'captions');
    break;
}
```